# What `/doctor` says about unused plugins in Claude Code

`/doctor` is Claude Code's checkup command, entered at the prompt of a session on the user's own machine. Among its output is a list of every skill, MCP server, and plugin the user installed. For any of these that were not used, the checkup recommends disabling them. A plugin author can ask teammates to run it to learn whether they still use the plugin.

```text
/doctor
```